To find out why a Claude-powered HVAC troubleshooting guide stopped improving, a developer wrote a script that tags failing eval cases by keywords in their titles. The tags say which topics fail but nothing about the cause.

The `/claude-api hillclimb` workflow, an iterative analyze, apply and run loop against a fixed eval, bases this diagnosis on transcripts. When the loop stalls, it spawns a fresh analyzer subagent, isolated in the same way as the analyzer used in ordinary rounds. That subagent takes every remaining failure in the train split and reads each transcript far enough to place it in one of five buckets: artifact gap (the model lacked a fact), grader disagreement (the grade looks wrong), harness/infra (the run broke), structural (the content exists but wasn't reached), or variance (results flip between identical-code runs). A failure fitting none suggests the tuned artifact may not be the bottleneck.